An applicant from a small shop and an applicant from a famous company should score the same if the work they describe is the same. The school on a resume should not move the ranking either, since it tracks class and money and says little about how someone will perform in a trade. Both exclusions, employer brand and school prestige, appear in the list of off-limits signals that Anthropic's hiring-screener skill (small-business plugin) gives Claude.